Half the cost of Claude Fable 5.1 buys a model for complex agentic coding and enterprise work, though the Fable models are still the highest-capability tier. At $5 input and $25 output per million tokens, this model matches the price and feature set of Claude Opus 4.8 and drops in as its replacement. Its biggest strengths are deep reasoning, test-time compute scaling, and agentic, long-horizon work, making it a step-change over 4.8. On Claude Platform it is called Claude Opus 5.